According to the zoom-video-sdk-react-native skill in the partner-built Zoom plugin for Claude, "Event-driven design is required for robust UI state" in a React Native app built on Zoom Video SDK. The skill supports this note with an example page, Event Handling Pattern (`examples/event-handling-pattern.md`), which it summarizes as routing from event listener to state.